**Why can't I run a sandboxed session from my home folder on Windows? I only asked for write access there, not read.**

A write root grants read too, and its grant is kept between sessions. For that reason, Anthropic Sandbox Runtime on Windows (alpha) checks write roots (`allowWrite`, and so the working directory) against profile exclusions exactly as it checks `filesystem.allowRead`. Exclusions are the paths kept out of the user-profile read grant. While such a grant is recorded, a session cannot use your profile directory, `AppData`, or any other directory that contains an excluded path as its working directory. Pick a narrower location, such as the project's own directory.